**Verify in the Encryption keys list on Claude Platform**

**Verify** is the control next to each key in the Claude Console's **Encryption keys** list. On Claude Platform, you click it after adding an Azure Key Vault customer-managed encryption key (CMEK), and the step comes before attaching the key to a workspace. A passing check displays **Connected**. When the check doesn't pass, the Console shows **Connection failed** instead.